**`list_packages` during a background test run**

`list_packages` is the quick stand-in tool in Anthropic's Python example for Claude async tools. Its call is answered on the spot with a final result, "api, web", whether or not tests are in progress. The slow stand-in, `run_tests`, is also answered on the spot: once the tests start in the background, it receives a result whose `status` is `"running"`.

```python
case "run_tests":
    first_results.append(start_tests(call.id, call.input))
case "list_packages":
    first_results.append(
        {
            "type": "tool_result",
            "tool_use_id": call.id,
            "content": "api, web",
        }
    )
```